Three lines is the threshold that Anthropic's math-olympiad skill sets for inlining: a lemma whose proof is that short or shorter, and which is used only once, gets merged into the surrounding proof. Two conditions keep a lemma separate, namely being used twice or having a statement that clarifies the structure by itself, even when the proof takes 1 line. A separate lemma should carry a descriptive name like "Combinatorial dimension bound" in place of "Lemma 2". The skill's Presentation Pass Prompt, used to rewrite verified proofs, calls this question "Lemma granularity".